An estate agency's programmer sends many property photos and floor-plan documents to the Claude Messages API in one request. The request fails, and he wants to find which files caused it without testing each one.

The error details tell him. `MediaDownloadFailedErrorDetails` has `error_code: "media_download_failed"`, and `MediaProcessingFailedErrorDetails` has `error_code: "media_processing_failed"`. Each carries `paths`, an array of strings giving the position of every image or document block he sent that failed with that code. The positions come in the order he sent the blocks, and nested blocks are included.

```json
{
  "error_code": "media_download_failed",
  "paths": ["messages.0.content.1", "messages.0.content.1.content.0"]
}
```

The two strings show the two forms a position takes. A path such as `messages.0.content.1` points at a block in a message, while `messages.0.content.1.content.0` points at a block inside a `tool_result` block.